**Decision guide: planning a cover or planning a test**

Instagram Reels Skills - Automations.app, a plugin in the Claude marketplace, packages 12 instruction-only skills for Instagram Reels. Its listing gives their range as concepts, hooks, scripts, storyboards, pacing, captions, covers, accessible editing, production briefs, series, Insights analysis and creative tests. Two of the skills produce plans, and the questions below separate them.

**Is the problem how one Reel looks in previews?** Choose `reels-cover-frame`. It plans a Reel cover along with a text hierarchy, meaning the ranking of words from most to least prominent. The listing sets three conditions for the result: it is truthful, it is readable, and it survives current feed and profile preview cropping.

**Is the problem a choice between creative options?** Choose `reels-creative-experiment`. It plans a bounded comparison, and the elements that the listing names for comparison are hooks, pacing, format or CTA (call to action). The plan relies on matched evidence and on decision rules that are agreed in advance, so the criteria for picking an option are settled before results are read.

**How do the outputs differ?** The first skill yields a plan for a cover and its text. The second yields a plan for a limited test. A creator whose headline is cut off in the profile preview has a cover task, while one who is unsure which of two hooks to use has an experiment task.